After switching to a homemade sandbox image with extra fonts, a static-site agency finds that its agent can no longer see the website's code. The agent reports an empty folder, and a developer starts prompting it to clone the repository by hand.

Self-hosted Claude Managed Agents clones a session's repositories into the sandbox, so find out why that didn't happen. Start with the session's events. A failed clone produces a `session.error` event that names the cause, and fixing that cause is the remedy.

When no such event exists and you build your own sandbox image, inspect how the image starts. It has to run `cma-with-repositories`, the script that clones the session's repositories, before it runs the worker, which is the process that executes tools such as `bash`.